**Q: I'm new to this. Say my designed protein is predicted to stick to the target. How does a binder-gauntlet report show whether it would get in the way of the target's normal partner?**

That question belongs to section 2, Function, of the dossier template in Anthropic's binder-gauntlet skill. The method is a superposition test, meaning a structural overlay, against the complex of the target with its natural partner or a known ligand. Three results are reported for each design. The first is the clash volume or the clashing-atom count. The second is the footprint overlap fraction, where a footprint is the patch of target surface being contacted. The third is a call written as "predicted blocker yes/no". Like every section of the dossier, Function ends with what it does not establish.